**The "Claude is disabled in this channel." reply in Claude Tag**

"Claude is disabled in this channel." is the only fixed sentence of the reply that Claude Tag posts in a switched-off Slack channel. What follows depends on who sent the message. One version continues "Your admin can re-enable it here." A sender who isn't a Slack workspace admin is instead told to ask their Claude workspace owner to re-enable it, and the link in that version goes to the Claude Tag product page rather than to admin settings.